**Worked example: tracing a failed auto-connect token exchange**

A user reports that an MCP server will not connect through enterprise managed authorization, also called auto-connect. An administrator traces the attempt in the Compliance API activity feed.

**Step 1: fetch the exchanges.**

```
GET /v1/compliance/activities?activity_types[]=mcp_server_managed_auth_token_exchanged
```

This activity type reports the outcomes of users' attempts to obtain an access token for an MCP server. The user tried five times, yet the feed shows a single failure for that `mcp_server_id`. That can happen, because repeated failures sharing a cause may be reported once until the cause changes. Had the request been refused before any token exchange was attempted, it would not be reported at all, unless the failure was "connector_scope_not_granted" or "identity_assertion_refused".

**Step 2: read the mode.** The activity's `managed_auth_mode` is "sso". That is IdP-managed auth, in which the organization's identity provider issues the identity assertion. The alternative value, "claude", is Claude-issued auth, in which Claude issues it. The same field, with the same two values, appears on `mcp_server_managed_auth_issuer_registered`.

**Step 3: match external logs.** The optional `authorization_server_issuer` gives the issuer identifier of the authorization server the exchange was attempted against. The optional `assertion_jti` is the JWT ID of the identity assertion presented to that server, included when an assertion was issued. The administrator searches for that JWT ID in the logs of the identity provider or the authorization server.

**Step 4: escalate.** If the logs don't settle it, the administrator contacts Anthropic support and quotes the activity's `correlation_id`, an optional opaque identifier for the exchange. Issuer registration activities offer a `correlation_id` for the same purpose.